# Design note: the remote view and the host machine in Claude Code Remote Control

With Remote Control, Claude Code keeps running on your computer, and claude.ai/code and the Claude mobile app act as a window into that local session. Several behaviors depend on which side of the window you are on.

**Shell mode isn't reachable remotely.** A line beginning with `!` that you send from mobile or web is delivered to Claude as a message, and it isn't run in shell mode. You can't launch `claude mcp login` that way.

**Connector authorization starts on the host.** When a claude.ai connector asks for authentication, neither the mobile app nor the web offers the `/mcp` panel. You obtain an authorization link with `claude mcp login` in a terminal on the session's machine, then open the link on your current device. Afterward, sessions you start connect to the connector by themselves, but one already in progress needs `/mcp reconnect`.

**Connection messages describe the link, not the work.** Seeing **Remote Control disconnected** or a **Can't reach** message at claude.ai/code or in the Desktop app tells you only that the browser or app lost contact with Claude Code. Claude, or a subagent you were watching, may or may not still be working. Check Claude Code's state on the computer to find out.

**Recovery depends on how the host process was started.** An interactive session that is still running and displays no failure reconnects without your help once the machine is awake and online. Server mode, started with `claude remote-control`, behaves differently: when the machine is awake but can't reach the network, Claude Code gives up after roughly 10 minutes and the process exits, so you have to restart the server.